Automatic placement of the prompt cache marker is available to Go programs that call the Claude API. With it, the marker lands on the last cacheable block of the request, and the developer does not attach it to any particular block by hand. The Claude Go SDK exposes this as a top-level `CacheControl` field on `anthropic.MessageNewParams`, set beside fields such as `Model`, `MaxTokens` and `Messages`. Setting `CacheControl` on a chosen block remains the way to pick the position explicitly.